**Q: Is Steerability the end of the AI Capabilities and Limitations course?**

No, more lessons follow it. In Claude Academy's "AI Capabilities and Limitations" course, Steerability is the last of the four core topics, but a closing section named "Putting it all together and next steps" comes afterward. That final section includes two lessons: "When Properties Collide", which directly follows "Try It Out: Steerability", and then "Next Steps". After "Next Steps", the course lists its Course Quiz and the completion badge.